Fatima is on call for a language-learning app, and her dashboard of Claude spans has gone quiet. She can't tell whether traffic dropped or deliveries to her collector are failing, and she has been searching the collector's access logs for clues.

The Claude API reports this from its own side. Her collector is registered as a telemetry destination, an OpenTelemetry endpoint under the beta organization endpoints, and it is represented by a `BetaTelemetryDestination` object. That object includes `delivery_health`, which holds the most recent delivery results for the destination. Its `traces` field, `delivery_health.traces`, gives the most recent results of the deliveries of spans.

Fatima reads that field next to `state`, which says whether the destination receives deliveries at all. The `updated_at` timestamp won't help here, because changes to `delivery_health` don't change it.